**`joinChannel` and `leaveChannel` in the Zoom Team Chat API**

`joinChannel` and `leaveChannel` are operation IDs in the Zoom Team Chat API. The first joins a channel and the second leaves it. They use the same path, ending in `/members/me`, and are told apart by HTTP method. The Team Chat reference of the partner-built Zoom plugin in anthropics/knowledge-work-plugins lists both under the Chat Channels tag:

```
POST   /chat/channels/{channelId}/members/me   joinChannel
DELETE /chat/channels/{channelId}/members/me   leaveChannel
```